**Version header: required when updating a key through the Claude API?**

It is optional. For the Update API Key endpoint, `POST /v1/organizations/api_keys/{api_key_id}`, `anthropic-version` is listed as an optional header whose value is a string. Anthropic's example call for this endpoint does include it, with the value `2026-10-21`, so that is the value to copy if you want your request to match the example.

In curl, the header takes one line alongside the others:

```bash
curl https://api.anthropic.com/v1/organizations/api_keys/$API_KEY_ID \
    -H 'Content-Type: application/json' \
    -H 'anthropic-version: 2026-10-21' \
    -H "Authorization: Bearer $ANTHROPIC_API_KEY" \
    -d '{}'
```